Matching the output of a finished Claude API batch back to its inputs relies on the label given to each request at submission, which returns as `custom_id`. Next to it, `result.result.type` tells whether the request `"succeeded"`, `"errored"`, was `"canceled"` or `"expired"`. Python code using the Anthropic SDK gets both from the Message Batches API by looping over `client.messages.batches.results` with the batch's `id`, shown here as `batch_id`.

```python
import anthropic

client = anthropic.Anthropic()

outcomes = {}
for result in client.messages.batches.results(batch_id):
    outcomes[result.custom_id] = result.result.type
```